Meridian Connector for QuickBooks lets Claude create arbitrary QuickBooks transactions, and its Claude marketplace listing names journal entries as one of the kinds covered. Beyond single transactions, the connector can be used to bulk-create invoices or to import credit card transactions. These abilities are part of the connector's role of letting Claude read from and write to QuickBooks Online.